The `agents/` directory of the StockPilot workshop, under `agent-decomposition/` in anthropics/cwc-workshops, separates the original inventory agent from the participant's version. `agents/before/` is the read-only original, built on the raw Messages API with a 402-line prompt. `agents/starter/` is the working copy, and its `agent.py` is the Claude Managed Agents (CMA) config to edit. `agents/cma.py` holds shared CMA helpers.

```
agents/before/       the original — raw Messages API, 402-line prompt (read-only)
agents/starter/      YOUR WORKING COPY — agent.py is the CMA config you edit
agents/cma.py        shared CMA helpers (deploy, run_session)
```